Calls to `open()` or `show()` in a Zoom Virtual Agent integration belong only after the SDK is ready. Readiness is established by waiting for `zoomCampaignSdk:ready` or `waitForReady()` once the SDK script has been loaded, and event handlers are registered after that wait and ahead of `open()` / `show()`. This ordering is step 3, "Lifecycle Order", in the Virtual Agent 5-Minute Runbook of the partner-built Zoom plugin in anthropics/knowledge-work-plugins.